**How does Claude Desktop get permission to read my Claude for Government Web data? I see a code on screen and don't know where it goes.**

The code goes into your browser. In Claude Desktop's import dialog, you click **Sign in to Claude for Government Web…** and then **Sign in** in the dialog that opens. Claude Desktop displays a one-time code and opens a tab in your default browser.

Switch to that tab, enter the code, and approve the request. If the browser asks you to sign in, use your work account. Do this promptly, because the one-time code expires after a few minutes. Once you have approved the request, return to Claude Desktop to continue the import.